**Supplying a Claude API key through the environment in TypeScript**

A server that has the environment variable `ANTHROPIC_API_KEY` set does not need to hand the key to the Anthropic SDK for TypeScript in code, because the client looks at `process.env['ANTHROPIC_API_KEY']` on its own. In the snippet below, the line inside the braces could be deleted with no change in behavior, provided the variable is set.

```js
import Anthropic from '@anthropic-ai/sdk';

const client = new Anthropic({
  apiKey: process.env['ANTHROPIC_API_KEY'],
});
```

The setting with this default is the `apiKey` option of the `Anthropic` client.